**I've looked after internal tooling for years and I like to read things before I roll them out. My impression is that with Claude Enterprise plugins you have to connect a Git marketplace first and only then find out what's inside. Is that right?**

That impression is mistaken for admins who use the Plugins API. Anthropic's generally available Plugins API lets a Claude Enterprise admin check a Git marketplace's contents before connecting it, so the inspection can come first. The same API offers a second kind of review at the level of a single plugin: you can download the files of a plugin version and read them. Both abilities are part of the Plugins API, which is available to eligible Claude Enterprise organizations.